**Project instructions in Claude: keep them concise**

Project instructions in a Claude project should be kept concise, which is one way for users on paid plans to make the most of the context window, the amount of content Claude can take in. Claude performs best when project instructions cover three kinds of material: general context around the project, key guidelines, and Claude's role. Limiting them to those items helps optimize the available context space.